Most screenplays never get read, according to Anthropic's case study on Jumpcut. The annual volume runs to hundreds of thousands of scripts, all seeking attention from creative executives, agents, managers and talent, and careful analysis of any one of them takes hours. Given that cost, many decision makers favor established writers, which hinders the production of novel ideas from newcomers. Jumpcut built its product ScriptSense, powered by Claude, to address this problem.